**What does the issuer config look like for a private Kubernetes cluster in Claude Workload Identity Federation, and where do the keys come from?**

When the issuer URL can't be reached from the public internet, as with `https://kubernetes.default.svc.cluster.local`, choose the `inline` JWKS source and supply the cluster's signing keys yourself. Fetch them from inside the cluster:

```bash
kubectl get --raw /openid/v1/jwks
```

The output is wrapped as `{"keys": [...]}`. Use only the contents of the `keys` array and leave the wrapper out:

```json
{
  "name": "onprem-k8s",
  "issuer_url": "https://kubernetes.default.svc.cluster.local",
  "jwks": {
    "type": "inline",
    "keys": [{ "kty": "RSA", "kid": "...", "n": "...", "e": "AQAB" }]
  }
}
```

You'll need to update these keys whenever the cluster rotates its service account signing key.